**Q: Our clinic already keeps case files and intake summaries. Why would Anthropic's legal-clinic plugin need a separate skill just for handoff memos?**

The `/semester-handoff` skill gives its own rationale. Law school clinics, it says, lose their entire workforce every semester and rebuild, and without handoff memos "case knowledge walks out the door with the student." The new student then starts from the case file and intake summary, which the skill calls "never enough." By its account, two weeks are wasted re-learning the case before the new student can do anything useful. The skill adds that the client experiences this period as a regression: calls go unanswered while the student catches up, and questions the client already answered get asked again.